**Looking up access groups in a Claude Enterprise tenant**

An administrator who needs to see which RBAC Groups exist in a Claude Enterprise tenant sends a GET request to `/v1/organizations/rbac_groups`. When only one group matters and its ID is already known, appending that ID to the path fetches just that group: `GET /v1/organizations/rbac_groups/{rbac_group_id}`. In the Claude API's beta Organization reference, these two operations are named List RBAC Groups and Get RBAC Group.